**Strict in tests, forgiving in prod: can the Claude API treat mismatched thinking differently per environment?**

Yes, through `thinking.block_binding.prefix_mismatch_behavior`. Models with preserved thinking, such as Claude Fable 5.1, run a prefix check that compares each returned thinking block with the conversation that produced it. This setting decides what a failure does. With `"error"`, the request fails with a 400, which suits a test suite. With `"drop_block"`, the block is dropped and the request succeeds, which you can use in production.

```python
BETAS = ["compact-2026-09-04", "thinking-binding-controls-2026-08-01"]
THINKING = {
    "type": "adaptive",
    "block_binding": {"prefix_mismatch_behavior": "error"},
}
```

The setting requires the `thinking-binding-controls-2026-08-01` beta header, and `compact-2026-09-04` goes with it when you compact. On Claude Sonnet 5.5 and Claude Haiku 5.5 it works only with adaptive thinking.